**Q: If Zoom answers 401 when I create a meeting, the Zoom plugin's pattern refreshes the token and tries just one more time, correct?**

Correct. `createMeeting(tokenBroker, userId, payload)` in the Zoom plugin's "Meeting + Webhooks + OAuth Refresh Orchestration" guide uses an inner `call()` function. It POSTs the JSON payload to `https://api.zoom.us/v2/users/${encodeURIComponent(userId)}/meetings` with a Bearer token from the broker, the object that caches and refreshes tokens. The retry logic follows:

```ts
let res = await call();
if (res.status === 401) {
  await tokenBroker.forceRefresh();
  res = await call(); // retry once with fresh token
}

if (!res.ok) throw new Error(`create_meeting_failed:${res.status}`);
return res.json();
```

Only a 401 triggers the forced refresh and single retry. If the final response is not OK, the function throws `create_meeting_failed:` plus the status.